Sketching a sequence for a new colleague, an engineer at a farming cooperative gets stuck. Their harvest-log summarizer on Cloud Run has a Google service account attached, and Anthropic has been told to trust it, but what happens between container start and the first Claude API reply?

Workload Identity Federation (WIF) works in three steps. First, the workload asks the Google metadata server for a signed identity token:

```text
GET http://metadata.google.internal/computeMetadata/v1/instance/service-accounts/default/identity?audience=https://api.anthropic.com&format=full
Metadata-Flavor: Google
```

Second, it exchanges that token at `POST /v1/oauth/token` and gets back a short-lived Claude API access token. Third, it calls the Claude API with the returned access token. The Anthropic SDKs handle the exchange and the refresh loop when given an identity token provider, such as `identity_token_provider` in Python. The flow needs a registered federation issuer, an Anthropic service account and a federation rule.